More than 20 AI agents can be effectively supervised by one team member in financial crime-detection workflows, McKinsey found. That finding was cited alongside a second number, that only about 2% of global financial crime was being caught by financial institutions, in Anthropic's October 30, 2025 article "Building AI agents for financial services".